The Outside Business Activity Request Form is what an Anthropic employee fills out to clear conflicts before consulting or joining a nonprofit board. As described in December 2025, the legal team's form collects the employee's department, manager and a description of the proposed activity. Claude analyzes the submission against the conflict-of-interest (COI) policy framework, asks for more information if it needs to, and sends a recommendation to lawyers via Slack for approval. Previously, lawyers had to interview employees with some back-and-forth to work out the details.